**What's the `redact` method on memory versions actually meant for? When would I pick it over simply editing the memory?**

Redaction is for leaked secrets, PII, or user-deletion requests. In Claude Managed Agents memory stores (public beta), editing a memory creates a new immutable version, and the earlier versions remain in the history with their content. Redacting scrubs the content from a historical version while keeping its actor and timestamps. In the Python SDK, call it with the `memver_...` ID of each affected version:

```python
client.beta.memory_stores.memory_versions.redact(version_id, memory_store_id=store.id)
```

For a secret that has already been written, delete the memory and redact the affected versions. Never store credentials, API keys or tokens in a memory store, because memories are returned verbatim into later sessions that mount it. Use vault `environment_variable` credentials instead.